**Decision guide: which use of the Checkout.com MCP fits the job?**

The Checkout.com MCP is the integration behind the Checkout.com plugin in the Claude marketplace. Its listing sets out three uses under three headings, and each one answers a different situation.

**The integration approach hasn't been chosen yet.** This case falls under "GET ONBOARDING GUIDANCE". Ask your AI agent to use the Guide tool, which appears in the tool list as `developer-documentation___guide`. According to the listing, the tool helps you choose the best integration path, and it does so with two things in view: your use case and your tech stack.

**You need to look something up or fix a problem.** "FIND INFORMATION" is the heading here. The listing names four activities: searching through the docs, browsing API schemas, reading integration guides and troubleshooting issues. It says that this work can be done directly from your code editor.

**The question is about payments in your account.** Turn to "INVESTIGATE PAYMENT OPERATIONS". This use lets you query payment data and statuses and review your payment operations. Lookups in the Production account are read-only.

| Your question | Use | What it covers |
|---|---|---|
| Which path suits my stack? | Onboarding guidance | The Guide tool |
| Where is this documented? | Finding information | Docs, API schemas, integration guides, troubleshooting |
| What is this payment's status? | Investigating payment operations | Payment data, statuses, review of operations |